**When a proxy leaves Claude Code's compressed responses unfinished**

A proxy between Claude Code and the model may fail to finish compressed responses. The workaround is to have Claude Code request uncompressed model responses, which the environment variable `CLAUDE_CODE_DISABLE_RESPONSE_COMPRESSION` does when its value is `1`. Check three limits first. You need Claude Code v2.1.331 or newer; project and local settings don't work for this variable; and for Remote Control or self-hosted runners, using it is not recommended.

```powershell
$env:CLAUDE_CODE_DISABLE_RESPONSE_COMPRESSION = "1"
claude
```